A user installing a Zoom SDK app from the Play Store can avoid downloading CPU architectures their Android device does not use. This happens when Google Play builds a separate APK for each kind of device automatically. The developer sets `enableSplit = true` inside the `abi` block in Gradle:

```gradle
android {
    bundle {
        abi {
            enableSplit = true
        }
    }
}
```

The app is then published as an Android App Bundle (AAB), one of the Android methods listed in the SDK Size Optimization guide of the Zoom plugin for Claude.